The Kowalah plugin, according to its listing in the Claude marketplace, gives a marketing leader a reference process for their function as a starting point. That process comes with KPIs (key performance indicators) and sourced benchmarks. The listing states the purpose in these words: "so you can see what good looks like."